Who looks inside `inventory/`? The question comes from a developer at a library consortium, whose Claude catalog assistant uses customer-owned storage on Amazon S3 under Enterprise Frontier Safeguards (EFS, in beta). She has seen report files in that part of the bucket and wants to match them to Anthropic's IAM roles.

Two of the seven roles list `inventory/` and read the bucket's configuration. The `maintenance` role reads the inventory reports themselves, whereas the `verify` role can read the inventory report manifests.

The `verify` role also has a working area, `verify/`, where it writes, reads and deletes test objects and their versions and lists object versions. Its permissions on the bucket's KMS key are `kms:GenerateDataKey`, `kms:Decrypt` and `kms:DescribeKey`.